**Q: I'm new to Claude plugins and just opened the Zoom one in anthropics/knowledge-work-plugins. Does its layout follow some standard, or did the authors make up their own?**

It follows the Claude plugin layout. The partner-built Zoom plugin is a Claude plugin for planning, building and debugging Zoom integrations, and the "Unreleased" section of its changelog records that the repository was aligned with the current Claude plugin structure. The entry names three pieces of that structure: `.claude-plugin/plugin.json`, `skills/` and `.mcp.json`. The plugin's README describes what each one holds. The plugin manifest is at `.claude-plugin/plugin.json`, the slash workflows are implemented as skills under `skills/`, and the bundled Zoom MCP connectors are defined in `.mcp.json`. The changelog lists this alignment under "Unreleased", with no version number or date attached.